The transparency log for Access Transparency (beta, Compliance API) comes without a dedicated permission. Access to it follows access to the Activity Feed: a key that can read an organization's feed can also read that organization's log from start to finish. This holds for a key issued for the organization and for a key issued for its parent. The readable content includes the event fields stored in entry bundles, the bundles of leaf bytes served at `GET /tile/entries/{index}`.